**My pinned Claude Agent SDK version is fairly old. Will the subagent limits be there when I move to Claude Opus 5?**

They may be missing. Older versions of Claude Code don't have these caps, so update Claude Code and any pinned SDK before you point your harness at Claude Opus 5.

For harnesses built on Claude Code or the Claude Agent SDK, the deterministic caps on subagent depth, concurrency, and spend are:

- `CLAUDE_CODE_MAX_SUBAGENT_SPAWN_DEPTH`, an environment variable
- `CLAUDE_CODE_MAX_CONCURRENT_SUBAGENTS`, an environment variable
- `max_budget_usd`, an SDK option, spelled `maxBudgetUsd` in TypeScript

The caps are relevant because Claude Opus 5 delegates to subagents more readily than prior models, and delegating small tasks multiplies cost and time.